**My understanding is that when a span carries more content than a destination's byte limit, Anthropic's API trims it before sending. Is that correct?**

That's right. In the Anthropic Terraform provider's `anthropic_telemetry_destinations` data source, the limit appears as `items.traces.max_content_bytes`, a read-only Number giving the most bytes of content that one exported span can contain. The API shortens longer content to this size before it delivers the span. A `null` value means that only the API's maximum applies. One condition matters: the limit applies once the destination's `traces.content_mode`, the setting for what exported spans contain, is `content`. Content here covers model prompts and responses, and tool inputs and outputs.